**Q: List all my Claude Message Batches, Python SDK. How?**

Loop over `client.messages.batches.list()`. Message Batches are asynchronous groups of Messages API requests, and this snippet for the Anthropic Python SDK prints the ID and status of each one:

```python
import anthropic

client = anthropic.Anthropic()

for batch in client.messages.batches.list(limit=20):
    print(batch.id, batch.processing_status)
```

Although the call passes `limit=20`, the loop does not stop after twenty batches. Iterating the returned object moves through every page automatically, so the `for` statement visits all of your batches. Each item is a batch object, with `id` identifying it and `processing_status` showing where it stands, such as `"ended"` or `"canceling"`.